**Why does Claude say my team hit a limit when I've barely used it?**

*I'm on a Team plan and got "You've reached your team's shared weekly usage limit." I've sent maybe a handful of messages this week, so this has to be a bug, right?*

It isn't a bug. That message, and its daily counterpart "You've reached your team's shared daily usage limit," mean your Claude Team plan has a cap on the combined usage of the whole team. The shared cap is separate from your personal limits. Because it measures the team's total, it can be reached while you still have usage of your own left.